Customers on a Team plan or an Enterprise plan who want to collaborate with Claude on long-running tasks and shared workspaces have a product for it, and its name is Claude Cowork. Either of the two plans supports using it. Those same two plans also have a setup for browser use within Cowork.